By default, a listing of Claude Tag Slack channels from the Claude API shows each channel's own stored values in `settings`, without resolving them against the settings levels above the channel. This view answers the question of what has been saved on the channel itself. The beta List Slack Channels endpoint (`GET /v1/organizations/claude_tag/slack_channels`) produces it whenever the optional boolean `include_inherited` is left out of the query or set to `false`.